An agent built on the Claude API sometimes needs knowledge that outlasts one conversation, yet carrying everything forward would fill its context window. Persistent files solve this: Claude writes what it knows into a directory, then reads, revises, or removes those files in later sessions, so its knowledge grows while the context holds only part of it. The feature that provides this cross-conversation storage and retrieval is the memory tool, available on every Claude 4 and later model.